**Valuation Reviewer: an overview of the plugin**

Valuation Reviewer is a plugin listed in the Claude marketplace on claude.com. Its listing sums up the job in one line: "Ingests GP packages, runs valuation template, stages LP reporting." In private equity, GP stands for general partner, the party that manages a fund, and LP stands for limited partner, an investor in that fund.

The plugin has five parts. Four of them are skills, named ic-memo, portfolio-monitoring, returns-analysis and xlsx-author. The fifth part, listed apart from the skills, is a component called valuation-reviewer, which shares its name with the plugin.

That namesake component carries out the three steps in the plugin's description. First it ingests the GP valuation packages for a fund. It then runs those packages through the valuation template. Last, it stages LP reporting. The component has a stated scope: it is meant for quarter-end portfolio valuation review, and it is not meant for deal-time underwriting.

Of the four skills, xlsx-author is the one concerned with how a spreadsheet is produced rather than with a kind of financial analysis. It writes a .xlsx file on disk instead of driving a live Excel workbook. The listing calls this mode "headless", and the skill is intended for managed-agent sessions in which no Office app is open.